**Q: The discovery URL on our Claude apps gateway responds fine, so the database must be good too, right?**

A separate request confirms that Postgres is reachable and writable. Ask the Claude apps gateway for a device authorization, which also shows that the device sign-in flow works:

```bash
curl -s -X POST https://claude-gateway.internal.example.com/oauth/device_authorization | jq
```

A working gateway answers with these fields:

```json
{
  "device_code": "…",
  "user_code": "WDJB-MJHT",
  "verification_uri": "https://claude-gateway.internal.example.com/device",
  "verification_uri_complete": "https://claude-gateway.internal.example.com/device?user_code=WDJB-MJHT",
  "expires_in": 600,
  "interval": 5
}
```

A failure at this step points to the database: either the gateway can't reach Postgres, or its database role can't write. Check the connection string and the role's grants. Windows PowerShell users should run `curl.exe`, since bare `curl` there rejects these flags.